**Version checklist for Claude Code hook restrictions**

Four behaviors of the hook-control settings depend on the installed Claude Code version. Administrators can compare their fleet against this list before relying on any of them. `allowManagedHooksOnly` limits hooks to those the organization deploys, and `disableAllHooks` switches hooks off without removing them.

| Minimum version | Setting | Behavior |
| :- | :- | :- |
| v2.1.238 | `allowManagedHooksOnly` | Marketplace `headersHelper` commands are blocked |
| v2.1.242 | `disableAllHooks` in managed settings | Agent SDK in-process hooks keep running |
| v2.1.309 | `disableAllHooks` in the SDK's `managedSettings` option | The key can take effect from this option |
| v2.1.310 | `allowManagedHooksOnly` | Monitors of plugins that aren't force-enabled don't start |

The `headersHelper` block has two exits. It does not apply to a marketplace declared by managed settings, and it lifts when `disableCommandPluginSources` is explicitly `false`.

A managed `disableAllHooks` of `true` disables all configured hooks, and that includes the managed ones. The v2.1.242 requirement concerns only the survival of hooks that the Agent SDK registers in process.

Meeting v2.1.309 is not always enough for the `managedSettings` option. If an administrator deploys managed settings on the machine, Claude Code disregards the key there until the administrator lets an embedding host add policy. Once it applies, it stops user, project, local, and plugin hooks and those in the SDK's `settings` option. It spares the administrator's managed hooks, the hooks of force-enabled plugins, and SDK hook callbacks.

For monitors, the deciding factor is whether managed settings force-enable the plugin through `enabledPlugins`; a plugin that is merely installed gets no running monitors while `allowManagedHooksOnly` is `true`.